**Using an `org:admin` OAuth token to manage an organization**

Holding an `org:admin` OAuth token was one way to authenticate organization management from a Claude SDK or the `ant` CLI as of August 26, 2026; the token was read from `ANTHROPIC_AUTH_TOKEN`. The alternative was an Admin API key, read from `ANTHROPIC_API_KEY`. The operations these tools covered included rate limits, API keys, service accounts, customer-managed encryption keys, workload identity federation issuers and rules, workspaces and their members, invites, members, and organization info. In the SDKs, this Admin API surface lived under `client.beta.organization`.